Marcus teaches middle school science and dislikes tools that open with a questionnaire about things he has already said. He describes his class in a few messages, asks for a lesson, and wonders how much he will have to repeat.

The `k12-lesson-plan-creation` skill, part of Anthropic's anthropics/k12-teacher-skills repository and included with Claude for Teachers, addresses this in its science reference. Before asking the teacher anything, Claude is told to assess four things from all available conversation signals. The first is the teacher's state. The second is whether the teacher uses the OpenSciEd curriculum. The third is the grade band: K–2, 3–5, 6–8 or 9–12. The fourth is the standard and phenomenon context, meaning any standard code, topic, anchoring phenomenon or unit that the teacher has named. Questions come only after this, when key information is still missing.